While building a podcast production service, a developer wants an agent to deliver show notes that are graded against a checklist. His draft code starts the run with the checklist and also sends a chat-style "please get started" note. Claude Managed Agents expects a single kind of kickoff. A session starts with either `user.define_outcome` or `user.message`, never both. Show notes are one checkable deliverable, so `user.define_outcome` fits: the harness grades each iteration against his rubric of criteria and the agent revises until it passes. The task wording goes in the event's `description`, and the extra message is dropped from the Python SDK call.

```python
client.beta.sessions.events.send(
    session_id=session.id,
    events=[{
        "type": "user.define_outcome",
        "description": "Write the episode show notes as report.md",
        "rubric": {"type": "text",
                   "content": "- No placeholder text, TODOs, or empty sections remain"},
    }],
)
```